The Claude Files API has left beta. For the Anthropic Python SDK, this means file operations go through `client.files` and carry no beta header. The SDK must be version 0.124.0 or later for this to work. Existing code that still sends the `files-api-2025-04-14` beta header can be migrated away from it.

```python
import anthropic
from pathlib import Path

client = anthropic.Anthropic()
uploaded = client.files.upload(file=Path("manual.pdf"))
```